# Reference: markers and tags used by the ai-governance-legal cold-start interview

The `cold-start-interview` skill in Anthropic's claude-for-legal repository writes its configuration to `~/.claude/plugins/config/claude-for-legal/ai-governance-legal/CLAUDE.md`. Each marker below signals a different state.

**`[DEFAULT]`** comes from the quick start path. That path asks only about regulatory scope and Part 0, which covers role, practice setting and integrations, and marks everything else `[DEFAULT]`. Running `/ai-governance-legal:cold-start-interview --full` later conducts the whole interview, while `/ai-governance-legal:cold-start-interview --redo <section>` repeats one part.

**`[PENDING]`** appears on unanswered fields after a pause and is distinct from `[PLACEHOLDER]`. A user pauses by saying "pause," "stop" or "let me come back to this." The partial configuration carries this comment at the top:

```
<!-- SETUP PAUSED AT: [section name] — run /ai-governance-legal:cold-start-interview to resume -->
```

On the next run, the user is offered a choice between picking up at that point and starting over. Questions already answered are not asked again.

**Placeholders** left by the interview must be deliberate skips. Before writing the practice profile, Claude is instructed to list skipped or placeholder answers and ask whether the user wants to fill them now or leave them. The skill prohibits writing a profile with silent gaps.

**`[premise flagged — verify]`** is a tag for the conversation during setup. When a user states a rule citation, statute number, case name, deadline, threshold, jurisdiction or registration number that can be sanity-checked, Claude is to check it before recording it. If it conflicts with Claude's understanding or with something the user pasted, Claude raises the conflict with this tag and asks which version goes in the profile. The skill's reason is that a wrong fact in CLAUDE.md propagates into every future output.